Arjun's list of Claude Code background sessions has filled up with finished experiments. He wants a shorter list, yet he hesitates to delete anything, because one of those conversations holds reasoning that he may want to revisit next month.

`claude rm <id>` suits him. This Claude Code command removes a background session from the list:

```bash
claude rm 7c5dcf5d
```

Clearing the entry leaves the conversation itself in place. Its transcript stays on Arjun's local machine, and he can get back to it through `claude --resume`. One exception can interrupt the cleanup: Claude Code may refuse to delete a session because of that session's worktree. A refusal of that kind has its own procedure for deleting the session afterward.